Breaking a drug's write-up into "Efficacy:", "Safety:" and "Limitations:" labels is ruled out when Claude writes a competitive map of drug rivals, and turning those labels into one-line paragraphs instead of bullets doesn't get around the rule. Bullets themselves have just three permitted homes in the map, namely Gaps, Sources and the "Other programs" lists, where each stays flat and no longer than two sentences. Both restrictions belong to the synthesis phase of asset-comps, a skill in Anthropic's GitHub repository anthropics/life-sciences.